**Q: We run several MCP server instances behind a load balancer. I assume asking the user for input mid-call means sticky routing or a shared store, so the answer reaches the right instance?**

Neither is required with Multi Round-Trip Requests (MRTR), introduced in the MCP 2026-07-28 specification. The pattern lets a server request additional information without maintaining any server-side state. When the server returns an `InputRequiredResult` to ask for input, it encodes whatever context it needs into the `requestState` field, an opaque string that the client echoes back when it retries.

The initial request and the retry are completely independent, so the instance handling the retry needs nothing beyond what is directly present in that retry request. Because the state travels through the client, your server MUST treat the returned `requestState` as attacker-controlled input.